**Does compaction on the Claude API take time?**

*Question:* I thought compaction was instant server-side trimming of old messages. Why does it come up when people discuss latency in long sessions?

**Answer:** It involves generation, so it isn't instant. Compaction replaces older turns of a conversation with a summary that the model writes on the server, and writing that summary is a generation in its own right. For latency in a long session, the main lever is therefore which turn waits for the summary. The aim is to take that wait off the user's path. Compaction also alters what the model sees, since a summary now stands in for the original turns. Check recall on an eval, to confirm that Claude still has the earlier details your task needs.